While tidying an internal tool that lists who each employee Plugin is shared with, Kenji notices that every request carries a beta header. He wonders whether he can drop it without breaking the call to his company's Claude Enterprise organization.

He can. On List Plugin Shares in the Plugins API, the header `anthropic-beta: ce-plugins-2026-09-01` is accepted but not required. The catch is that a request without that beta header must send `anthropic-version`. Removing the beta header and sending no version header leaves the request incomplete.

A request in the form without the beta header looks like this:

```bash
curl https://api.anthropic.com/v1/organizations/plugins/$PLUGIN_ID/shares \
    -H 'anthropic-version: 2026-10-21' \
    -H "Authorization: Bearer $ANTHROPIC_API_KEY"
```

Kenji may also leave the tool as it is, because the endpoint still accepts the beta header.